**Why does my Claude Managed Agents UI sit blank and then dump the whole reply at once?**

That is the default delivery. In Claude Managed Agents (beta), the agent's response text arrives on the session event stream as buffered `agent.message` events. Each one is emitted only after the model request that produced it completes, so nothing from that request is visible while generation is under way.

Event deltas close that gap. They are an opt-in preview mechanism that sends fragments of the response text while the model is still generating it, so your client can render a live preview. The complete `agent.message` still follows once the model request finishes.